Unwanted access is possible in two ways after self-hosted Claude Managed Agents is upgraded from 0.17.0 or earlier. Agent tokens that should be blocked can pass a verifying service whose deny rule on the `sub` claim wasn't revised for the new claims. Strangers might also sign in, or the server might fail to start, if role assignment isn't limited for an issuer used by other organizations too. Google and GitHub Actions are examples of such issuers.